**Q: I assumed a model used as a grader would be neutral about answer length unless I asked it to care. Do I really need to mention length in the judge prompt for my Claude API eval?**

You do, because the default runs the other way. LLM judges reliably prefer longer answers unless told otherwise, an effect known as verbosity bias. Stay silent on it and a variant that pads its replies can outscore a tighter one with the same substance.

Put an explicit line in the judge prompt, along these lines:

```text
Do not reward length for its own sake.
```

A longer answer can still win when its extra content is worth something. The instruction only removes credit for bulk.